Once a repository holds several Claude API resource files, for example under `agents/`, `environments/`, and `deployments/`, they can all be handled in a single run. The result is that `claude-lock.json`, the lockfile recording the resource each file created, lists each of the project's files. To get this, pass the directory as the argument: `ant apply .`, using `ant` CLI 1.30.0 or newer.